**System messages inside the history are part of the record**

Once a `role: "system"` message has been appended in the middle of a Claude API conversation, later `thinking` blocks depend on its staying as sent. Regenerating it from a template changes the history, and so does leaving such messages out, which happens when a sub-agent's transcript is replayed from a store that never kept them. Save them alongside the other turns and send them back word for word. Otherwise preserved thinking reports `system_block_rerendered` or `system_blocks_stripped`.